**Q: I'm new to the Anthropic Terraform provider. Looking at `anthropic_service_accounts`, it seems I don't have to pass it anything at all. Have I got that right?**

You have. The schema for the `anthropic_service_accounts` data source lists no required arguments. It has two optional ones: `include_archived`, a Boolean that decides whether archived resources are included, and `max_items`, a Number that caps how many items are fetched. An empty block leaves both unset, or you can set either or both:

```hcl
data "anthropic_service_accounts" "example" {
  include_archived = true
  max_items        = 25
}
```

Left unset, `include_archived` defaults to false and all items are fetched. The results arrive in the read-only `items` list.